**Q: Since our migration to the Enterprise Admin Console, one of my scheduled tasks in Claude Desktop just sits there waiting for me to approve something. It never did that before. Why?**

Your task most likely arrived without its permission mode. During migration, a scheduled task lands on **Auto** only if it ran on Auto or in bypass permissions mode and its tab (Claude or Code) offered Auto when the device migrated. Any other task, including one whose tab doesn't offer Auto, comes over with no permission mode set.

Until you set the mode again, a run that needs an approval waits for you, so set the permission mode on that task. "Always allow" choices in scheduled tasks aren't migrated either, so you make those again too.